# Contributing guide: changing the agent in this repository

This repository holds the definition of our release-notes assistant, which runs on Claude Managed Agents (beta). The *agent* is the persisted configuration that every *session*, or individual run, references. We manage it with `ant apply` from the `ant` CLI.

**Where the agent lives.** It is defined in a version-controlled file. Running `ant apply` syncs that file and records the agent's ID in `claude-lock.json`. The service loads that ID for each run.

**How to change it.** Edit the file, get the change reviewed, and re-run `ant apply`. In general, Managed Agents changes an existing agent's behavior through `POST /v1/agents/{id}`, which is preferred over creating a new agent. Agents managed with `ant apply` are the exception, and ours is one of them. An update made outside the files causes the next `ant apply` to refuse to run, so please don't call the update endpoint by hand.

**What your change affects.** An update that changes the agent bumps its version. New sessions pick up the latest version by default, so your edit reaches them as soon as it is applied. A caller that must stay on a particular version has to pin it by passing `{type: "agent", id, version}` in the `agent` field when creating the session.

**Why we keep a single agent.** All of our versions belong to one agent object. That history lets us roll back when an edit makes the assistant worse, and it lets us A/B test two versions side by side. Neither works if code calls `agents.create()` fresh on every run, so pull requests that do so will be sent back.